**Q: We run on OKRs. How would roadmap-update structure a roadmap around them?**

An OKR-aligned roadmap maps items directly to Objectives and Key Results. As the roadmap-update skill in Anthropic's Product Management plugin describes it, you start with the team's OKRs for the period. Under each Key Result go the initiatives that will move that metric, along with each initiative's expected impact on the Key Result. According to the skill, this creates clear accountability between what you build and what you measure. It recommends the format for organizations that run on OKRs, and says it is good for ensuring that every initiative has a clear "why" tied to measurable outcomes.